The brand team at Hannah's publishing house keeps its fonts and colors in a repository of its own. To avoid duplicating files, Hannah linked that repository into the one that lists the company's plugins. Employees see no trace of the brand in Claude Desktop on third-party (3P), and `main.log` in the app's logs folder has the plugin's name with the word `external`.

A design system plugin, which packages brand templates for Claude's designs and slides, has to live in the marketplace's own repository. The folder named in `plugins[].source` must be in that same repository, not a Git submodule. Hannah fixes the `external` error by moving the plugin in:

```text
acme/brands
  .claude-plugin/
    marketplace.json
  acme-design-system/
    .claude-plugin/
      plugin.json
    design-system/
```

The plugin's entry in marketplace.json then uses `"source": "./acme-design-system"`.